`Access-Control-Allow-Origin: https://pivot.claude.ai` is the CORS header that every URL fetched by the Claude Office add-in has to return. The add-in is a browser running inside the Office taskpane, so `bootstrap_url`, every `mcp_servers[].url` and every `skills[].url` are requested browser-side. If the header is absent, the server still returns 200, but the browser blocks the response, the add-in gets nothing and its logs don't say why. The claude-for-msft-365-install bootstrap guide calls this the most common "it's not working" cause.